**A model picker for film-shoot planners**

A production-scheduling tool is adding a dropdown so that crews can choose which Claude model plans their shooting days. The developer has one global settings object for thinking and intends to share it across every entry in the menu.

Four parts of thinking on the Claude API are specified model by model, so a table with one row per model fits better. Its columns are:

- how the model handles each value of the `thinking` field;
- which earlier thinking blocks, the blocks that thinking adds to responses, the model keeps;
- whether the model writes progress updates;
- whether the model supports extended thinking.

The developer fills in each row from the documented rules for that model and never by copying the row above. When a new model joins the dropdown, its four cells are looked up before it ships.